A board-game café's reservation bot, written in TypeScript, parses Claude's text by hand, runs it through Zod, and casts the result. Three steps can shrink to one call with JSON outputs, the structured outputs feature that makes Claude's reply follow a schema. The Claude TypeScript SDK divides the job between two functions.

```typescript
import { z } from "zod";
import { zodOutputFormat } from "@anthropic-ai/sdk/helpers/zod";

const BookingSchema = z.object({ name: z.string(), needs_teacher: z.boolean() });

const client = new Anthropic();

const response = await client.messages.parse({
  model: "claude-opus-5-6",
  max_tokens: 1024,
  messages: [{ role: "user", content: "Extract the booking: ..." }],
  output_config: { format: zodOutputFormat(BookingSchema) }
});

console.log(response.parsed_output);
```

On the request side, `zodOutputFormat()` transforms the Zod schema so it can be sent as `output_config.format`. On the response side, `client.messages.parse()` validates what Claude returned. The bot reads `response.parsed_output`, which is already parsed and typed to match `BookingSchema`.